Competitive intelligence and project tracker are two connector categories in Anthropic's sales plugin, and each has one included server. Competitive intelligence (placeholder `~~competitive intelligence`) includes Similarweb, with Crayon and Klue as other options. Project tracker (placeholder `~~project tracker`) includes Atlassian (Jira), with Linear and Asana as other options. The placeholders are the shared names these categories have across plugins.